**Running Chromium from a Claude Code sandboxed command on Linux or WSL2**

If Claude launches Chromium while Claude Code's Bash sandboxing is restricting its shell commands, the browser can fail on Linux and WSL2 with this message:

```text
No usable sandbox!
```

Chromium is one of the programs that create user namespaces, and such programs can break in that environment. Getting past the error means giving up Chromium's built-in sandbox for web content. The flag that does this is `--no-sandbox`.